**Q: I've built agent loops before and want to inspect state between requests. Does the Claude Cookbook memory notebook have a helper that doesn't run all the way to the end?**

A: Use `run_conversation_turn()` from the notebook's `demo_helpers.py`. It behaves like its sibling `run_conversation_loop()`, which calls Claude's API with the memory tool enabled and executes the memory operations, with one difference in when it returns. The loop version keeps going until Claude stops using tools, while `run_conversation_turn()` hands control back after one API call.

That makes it the helper to pick when you need fine-grained control over each turn, and the notebook uses it in Example 3. Both are Python functions imported from the same module:

```python
from memory_demo.demo_helpers import (
    run_conversation_loop,
    run_conversation_turn,
)
```